Taylor Malmsheimer, COO of the AI workforce transformation company Section, said in Anthropic's case study that results from AI were already visible in the company's business model. Malmsheimer's projection for the year of the case study was, "We'll 8X the number of employees we upskill this year, yet we're spending less on delivery and administration costs than we did last year."